Sofia wrote a small program that lets Claude work with design files on an architect's own computer. Her colleagues want it, but none of them has programming languages installed, and she does not want to walk each of them through setup.

The `build-mcpb` skill of the MCP Server Dev plugin, listed in the Claude plugin marketplace, is built for this. It packages a local stdio MCP (Model Context Protocol) server together with its runtime into an installable MCPB bundle. Because the runtime travels inside the bundle, the user's machine needs no Node.js or Python. The skill applies to local stdio servers, which suits Sofia's case of local machine access. She runs `/mcp-server-dev:build-mcpb` to package her server, and the architects install the resulting bundle.